**Running results and late results are appended content**

Running results and late results are what an application sends for async tool calls in the Claude Messages API: the first while a call is in progress, the second later on. Both count as new content at the end of the conversation, which is why they pass the prefix check of preserved thinking. Position helps with prompt caching too. Since a late result sits at the end of `messages`, already cached content usually isn't changed, though some preceding responses make an exception.